When only normalized gene expression is wanted from a totalVI model trained on CITE-seq data (RNA plus surface proteins), the protein half of the result can be thrown away during unpacking. Anthropic's Bio-Research plugin shows this pattern in the totalVI reference of its scvi-tools skill: the RNA values are bound to `rna_normalized`, the protein values to `_`, and the RNA is then saved on the AnnData object as a layer named `totalVI_normalized`. The method being unpacked is `get_normalized_expression`.

```python
rna_normalized, _ = model.get_normalized_expression(return_mean=True)
adata.layers["totalVI_normalized"] = rna_normalized
```